**Q: How do I match a workspace override to the org-level Claude rate limit it corresponds to?**

Compare `group.id`. Each entry from Claude Platform's Rate Limits API has a `group` object identifying its rate limit group, and the `id` inside it is an opaque identifier with the `rlg_` prefix:

```json
"group": { "type": "batch", "id": "rlg_01Wn3pBz6kCg9vHtQ7mLxD5a" }
```

A given group carries the same `id` on every workspace override and in every organization, and that value never changes. An override and an organization entry with equal `group.id` values therefore refer to the same group. The same property makes it the field to use when lining up entries from different organizations or mapping them to a catalog you maintain. Treat the string as opaque, and take care to read the `id` nested in `group`, not the entry's top-level `id`.